**Testing whether a network lets the Claude Code installer download**

When a Claude Code installation may be failing for network reasons, check whether the download server answers. Users of Windows PowerShell should type `curl.exe` explicitly, since `curl` there is an alias for `Invoke-WebRequest`, which does not accept `-sI`:

```powershell
curl.exe -sI https://downloads.claude.ai/claude-code-releases/latest
```

A macOS or Linux terminal takes the same URL with ordinary `curl`:

```bash
curl -sI https://downloads.claude.ai/claude-code-releases/latest
```

Both commands test the host the installer fetches from, `downloads.claude.ai`.